Disabling and deleting are two actions on a customer-managed encryption key (CMEK) that separate Anthropic from the data the key protects. A CMEK key lives in the customer's own AWS KMS, Google Cloud KMS, or Azure Key Vault, and Anthropic uses it to encrypt certain data at rest that Claude stores. Once the key is disabled, Anthropic can no longer decrypt that data within about an hour. If the key is deleted, Anthropic can't recover the data.